**Design note: account layout ahead of linking to Anthropic**

*Context.* Our company uses Claude on AWS in two ways: staff use an internal assistant, and outside customers use our product. We plan to link cloud accounts to our Anthropic organization in Anthropic's Verification Portal.

*Decision 1: two accounts.* A company with both internal use and customer use should keep them in separate cloud accounts. We will split the workloads first and link afterward.

*Decision 2: the organization for each link.* The purpose of a link selects the organization. A link made for a program comes from the organization that has the program or is applying for it. A link made to send user profile IDs comes from the organization that creates the user profiles. Should one account serve both purposes while those organizations differ, our Anthropic account team tells us which to use.

*Decision 3: a screening step.* Before each link, the owner answers four questions, and any yes means contacting the account team first:

- Does the account already have zero data retention (ZDR) or a data retention exemption?
- Does another of our Anthropic organizations use it, such as one behind Claude Platform on AWS or Claude Models on Google Cloud (Anthropic managed)?
- Is it an AWS GovCloud (US) account, or the standard account associated with one?
- Do we offer ZDR to end customers?

The last question concerns the company as a whole. A company that offers end customers ZDR needs a plan for separating eligible traffic before it links anything, so a yes there pauses every link on our list.